**Storage note: which Claude Managed Agents events belong in a transcript table**

An application copies events from a Claude Managed Agents (beta) session stream into a database table whose primary key is the event `id`. After live previews were enabled to show assistant text during generation, two new event types began to arrive, and neither fits the table.

Here is the first of them:

```json
{"type": "event_start", "event": {"type": "agent.message", "id": "sevt_01abc..."}}
```

`event_start` opens a preview. Its nested `event` object announces the `type` and `id` of an event that has not been delivered yet. The second type, `event_delta`, carries fragments of text. Even their names stand apart: every other event type follows the `{domain}.{action}` pattern, as in `agent.message`, and these two are the only exception.

**Why they are left out of the table**

- They have no `id` and no `processed_at` of their own.
- They exist on the stream only. `GET /v1/sessions/{id}/events`, the polling endpoint, never returns them, so a table that held them would not match a history fetch.
- The buffered `agent.message` is the authoritative record. A writer that ignores previews still stores a complete, correct transcript.

**Where they go instead**

Preview text lives in a scratch buffer. On `event_start` the client creates an empty entry for the announced `id`, and each delta adds its `delta.content.text` under `(event_id, delta.index)`. The `id` in `event_start.event`, the `event_id` on each delta and the `id` of the buffered message are one and the same value. When the message arrives, the client finds the buffer through that value, discards it, renders the message's content and writes that message as the row.